In Anthropic's Data Analyst plugin, the `sql-queries` skill puts syntax errors first on its debugging checklist and tells Claude to check the failed query for dialect-specific syntax. It gives two examples involving BigQuery. The first is `ILIKE`, a case-insensitive pattern match that the skill lists for PostgreSQL and Snowflake but describes as not available in BigQuery:

```sql
column ILIKE '%pattern%'
```

The second example runs the other way: `SAFE_DIVIDE` exists only in BigQuery, according to the skill.